Freeform, the blank-canvas breakout in Anthropic's agent-sdk-workshop, advises participants to iterate on the prompt more than on the components. Components here means the tool categories and sub-agents selected in `config.py`. The reasoning is that in most cases the component selection stabilizes quickly, so the real work of building the agent lies in prompt tuning, which means repeatedly revising the system prompt and running the agent again.